**Q: I'm piecing together a timeline for my team. When did Opus 4.6 show up in Claude Code? A coworker also says Claude started remembering things on its own around then, which I doubt.**

A: Your coworker is right, and both changes came in the same release. Claude Code 2.1.32, dated February 5, 2026, made Claude Opus 4.6 available. That version also changed Claude Code so that Claude automatically recorded memories as it worked and recalled them as well. For your timeline, put Opus 4.6 availability and automatic memory recording and recall under one entry: version 2.1.32, February 5, 2026. The `claude --version` command prints the version installed on a given machine.